**Claude Code Q&A: image resizing and `XDG_CONFIG_HOME`**

*I take big screenshots. Did Claude Code ever start shrinking images on its own so the API doesn't reject them? Also, unrelated, I use `XDG_CONFIG_HOME` and wonder whether it's honored.*

Your two questions point to a single release, Claude Code 1.0.28. Starting with that version, Claude Code resized images before upload, and the purpose was to prevent API size limit errors. Version 1.0.28 also added `XDG_CONFIG_HOME` support for the configuration directory. The answer is yes on both counts, with 1.0.28 as the version that introduced each change.